A stress analyst receives a set of freshly generated design alternatives and looks for load results, assuming the step that built the geometry also tested it. There are none.

That is by design in Anthropic's claude-for-manufacturing plugin. The `design-space-explore` skill does not run simulation. It produces the variants and the variant manifest, the table that describes them one row at a time. An analysis tool or a person then evaluates each variant and returns results, which the `trade-study-report` skill consumes. The contract calls this the handoff boundary.

The boundary explains two choices in the manifest. The field `analysis_results` is optional, an object or null, since a manifest can exist before any analysis has been run. It also lives on the variant row rather than in a separate payload. The analyst's results for each variant therefore belong in `analysis_results` on that variant's own row.